Before rewriting a billing subagent as part of the main agent, a prompt engineer at a telecom company reads its prompt and wonders which parts to write down for later. In Anthropic's single-agent-loop-kit, that rewrite is called the fold step: a subagent is turned into a skill and tools in the main agent. The kit's plan template, `skill/templates/PLAN.md`, has a Prompt notes section for what the fold step will need from each prompt.

It names four things to record: hard limits that belong in tools, persona to drop, instructions about other agents, and router rules that conflict. He goes through the prompts and adds a bullet for each finding, so that the notes are already in the plan when the billing subagent's turn to fold comes.